**`MAINTAINERS.md` in the MCP specification repository**

`MAINTAINERS.md` lists the current maintainers of the Model Context Protocol (MCP) project. The file is on the `main` branch of the specification repository, `modelcontextprotocol/modelcontextprotocol`, at https://github.com/modelcontextprotocol/modelcontextprotocol/blob/main/MAINTAINERS.md. It names the people who hold the role now, while the Governance document covers who decides what and the Contributor Ladder serves those seeking a bigger role.